Staff at a state archive search the catalog through Claude Desktop dozens of times a day and complain about approving each search. Henrik, their organization owner, would rather let each archivist decide whether Claude should ask.

The fit is to leave the search tool unlisted in the **Tool policy** of the Claude for Government connector, which links Claude to the catalog's MCP server. On Claude Desktop, an unlisted tool carries no rule from the organization: nothing in the policy blocks it or makes it ask first. The member's own choices decide whether Claude asks, and those choices can include lasting approval. Since Henrik had listed the tool and switched it on, he edits the connector and removes that tool's row, which takes his rule off it. To block the tool later, he would list it again and switch it off.